**Managed Agent sessions and Messages API requests as tunnel tests**

A Managed Agent session or a Messages API request doubles as the end-to-end test for an MCP tunnel (research preview on Claude Platform) installed with Anthropic's Helm chart. Put a tunneled server URL, shaped `https://<route>.<your-tunnel-domain>/<path>`, into either one, and the check runs from Anthropic's side. Should it fail, read the pod logs of both containers:

```bash
kubectl -n mcp-tunnel logs deploy/mcp-tunnel -c mcp-proxy
kubectl -n mcp-tunnel logs deploy/mcp-tunnel -c cloudflared
```